# Export or copy: what arrives, and what happens to scheduled tasks

Claude Desktop on third-party (3P) data can reach a new device in two ways. With an export, the user saves a zip file on the old device and imports it on the new one. With a copy, an administrator copies the user's folders to the same paths.

**Is a copy available?** It's available on devices that get their configuration from MDM or the Enterprise Admin Console, and an administrator performs it.

**What does a copy bring?** It moves more than an export does:

* Chats, tasks, and Code sessions
* Projects, project instructions, and memory
* Live artifacts (interactive pages), designs and slide decks, and design systems that the user added
* Scheduled tasks, skills, and plugins
* Attached files
* Local MCP server settings and app preferences

**What state are imported items in?** After an import, plugins, skills, and scheduled tasks are off, including those that were on before. The import's last screen names the ones that were on.

**How do you avoid running a scheduled task twice?** Both routes carry this risk, and the fix is on the old device each time.

* After an import, the user turns a task off on the old device before turning it on at the new one. Otherwise it runs on both.
* After a copy, the administrator retires the old device or turns off its scheduled tasks in Claude Desktop there. If the old device stays in use, its enabled tasks run on both devices.

A copy has one more effect to expect: any scheduled task that recently missed a run also runs once, soon after launch on the new device.